An internal gateway at a publishing house validates Claude requests before forwarding them. Editors' tools can flag a request as "answer directly, no reasoning first", and the gateway's maintainer wants an allowlist so the flag is refused early for models that cannot honor it.

The feature involved is turning off thinking, and these models support it:

- Opus: `claude-opus-5`, `claude-opus-4-8`, `claude-opus-4-7`, `claude-opus-4-6`, `claude-opus-4-5-20251101`
- Sonnet: `claude-sonnet-5-5`, `claude-sonnet-5`, `claude-sonnet-4-6`
- Haiku: `claude-haiku-5-5`, `claude-haiku-4-5-20251001`

Claude Sonnet 5.6 stays off the allowlist because it always thinks. The gateway should also account for per-model rules: Claude Sonnet 5.5 takes `{"type": "between_tools"}`, while Claude Opus 5 and Claude Haiku 5.5 take `{"type": "disabled"}`, and all three need effort at `high` or lower.